**I just saved a change to `~/.claude/statusline.sh` and the bar at the bottom of Claude Code looks exactly the same. What did I miss?**

Probably nothing but a trigger. Edits to a Claude Code status line script show up the next time an update trigger re-runs the script. Triggers include a new assistant message arriving, the permission mode changing, Vim mode toggling, `/compact` finishing, or a `refreshInterval` timer elapsing if you configured one. Cause one of those and the edited script's output appears.

Editing the script file differs from editing the setting that points to it. When you change the `command` value in your `statusLine` settings, Claude Code runs the new command right away.